Austin Lau, a growth marketer at Anthropic, described what he sees as the common approach to AI in his field in an article dated January 26, 2026. "Most marketers probably approach AI in the same way, where they just see it as a way to help streamline things like writing copy or brainstorming," he said. He added: "But they haven't really thought through what are the actual areas that they can truly embed tools like Claude into their workflow."